The Messages API endpoint, `/v1/messages`, used with the `browser` toolset, is the only endpoint listed under the data handling terms of Claude's browser use tool. A request turns on the tool with one entry in its `tools` array, with no `name`:

```json
{"type": "browser_toolset_20260801"}
```

Under those terms, the tool is eligible for zero data retention (ZDR), with restrictions that apply to Covered Models, and it is not HIPAA eligible.